**Expected audience** is a value that the Claude Console shows on a Sign in with Claude (beta) app's **Client authentication** tab once you click **Save** on the signed-JWT settings. It tells you what to put in client assertions, the short-lived JWTs that your identity provider issues to your back end. Each assertion must have exactly that audience in its `aud` claim.